Consider a large collection of documents that Claude should summarize, with the results read at some later point. Watching the text appear incrementally adds nothing here, so Messages API streaming has little to offer. What the job needs is asynchronous handling of a large volume of requests. On Claude Platform, the feature meant for that situation, where real-time responses are unnecessary, is batch processing.